**Q: We never configured logging, yet the Anthropic TypeScript client prints warnings. How do we show only errors?**

You see warnings because the default level is `'warn'`. Switch to `'error'` with the `logLevel` client option:

```typescript
const client = new Anthropic({ logLevel: "error" });
```

The SDK has five levels. Going from quietest to most verbose:

- `'off'` shows no log messages.
- `'error'` shows only errors.
- `'warn'`, the default, shows warnings and errors.
- `'info'` shows info messages, warnings and errors.
- `'debug'` shows debug messages, info, warnings and errors.

The `ANTHROPIC_LOG` environment variable sets the level too, though the client option overrides it. One exception applies to every level, `'off'` included: deprecation warnings can still appear.